**Keys in the agent view dispatch input of Claude Code**

The agent view dispatch input in Claude Code received new key behavior in version 2.1.248. Pressing shift+enter there now inserts a newline, which matches how the key combination works in the prompt. Pressing ctrl+enter is now the combination that dispatches what was typed and attaches. Both changes shipped together in that release.